**The restart deadline and the Claude for Government Web import**

The restart deadline is the period within which an agency's users are asked to restart Claude Desktop. It applies when Anthropic enables the Claude for Government Web import for an organization: Claude Desktop then asks anyone already in that organization to restart within the deadline. Administrators are advised to have the import enabled before moving everyone into an organization that they added.